Samira, a sysadmin at a small nonprofit, packaged a research chatbot into a container and started it, but colleagues on other machines cannot reach the page. The software is the Chat SDK × Claude Managed Agents quickstart.

By default its server binds to `127.0.0.1`, which is loopback-only on purpose. A VM or container running `npm start` works once `HOST` is set to the bind address, so Samira needs to set that variable.

The other requirement concerns the host itself. The quickstart can be deployed anywhere that lets a response stream stay open for minutes, because `/api/chat` holds its response open for the whole research turn. Serverless synchronous function limits are often seconds, so such a platform must be checked for long streaming support first. The demo `getUser` also trusts every caller, so the deployment should be gated first.